When an agent is switched to `claude-sonnet-5-6` on the Claude API and its calls come back with status 400, one question to ask is whether the request compels the model to call a tool. That setting is known as forced tool use, and it is one of the named settings that can produce a 400 on Claude Sonnet 5.6. The place to check is the "Request requirements" part of the migration guide for this model.